A university student trying out Anthropic's computer use demo watches his first image build run for minutes. He plans to change a few Python files many times that afternoon and worries that every edit will cost the same wait.

The `verify` skill in the `computer-use-demo` directory of the claude-quickstarts repository explains the timing. A cold build, one with nothing cached yet, takes several minutes because it includes apt packages, LibreOffice and a pyenv Python compile. The `requirements.txt` layer is cached separately, so changes that touch only source files rebuild in seconds.

He therefore pays the long wait up front and then reruns the same command after each source edit:

```sh
docker build . -t computer-use-demo:verify
```

The skill's promise of a rebuild in seconds applies to source-only changes.